Markifact's SEO MCP, the connection behind the SEO by Markifact plugin in the Claude marketplace, does more than read reports. Its listing says that it inspects indexing and that it submits sitemaps and URLs. These actions come with a stated condition, which the listing words as "Every change waits for your approval." A sitemap submission, for example, is held until the user approves it.